File text that the Claude app sends inside a message bypasses file checks, the Claude Enterprise beta that screens claude.ai uploads through an organization's AI security server. A prompt check is the one kind of check able to see that text, although a long text may be visible to it only partly or not at all. Organizations running file checks should therefore leave the Inference hooks setting **Check prompts and tool calls** turned on.